**Q: How do I give a skill a short getting-started part without losing the advanced material?**

Use "High-level guide with references," the first progressive disclosure pattern in the skill-creator skill from Anthropic's financial-services repository. Progressive disclosure means loading skill content into context in stages. SKILL.md, the skill's instruction file, carries a quick start and links out for advanced features, as in the guide's PDF-processing example:

```markdown
# PDF Processing

## Quick start

Extract text with pdfplumber:
[code example]

## Advanced features

- **Form filling**: See [FORMS.md](FORMS.md) for complete guide
- **API reference**: See [REFERENCE.md](REFERENCE.md) for all methods
- **Examples**: See [EXAMPLES.md](EXAMPLES.md) for common patterns
```

The guide says FORMS.md, REFERENCE.md or EXAMPLES.md is loaded only when needed.